Ravi is building a terminal interface for an agent that his operations team uses. Space is tight, and he wants a small tag above each question that Claude asks. His workaround chops the first few words off the question text, which produces tags like "How should I".

The Claude Agent SDK already supplies a tag. Claude asks clarifying questions by calling the `AskUserQuestion` tool, whose input arrives at the `canUseTool` callback (`can_use_tool` in Python) as a `questions` array. Every question in that array has a `header` field, a short label with a maximum of 12 characters. The question "How should I format the output?" might carry the header "Format", and "Which sections should I include?" might carry "Sections". Ravi can reserve 12 characters for the tag, print `header` there, and show the full `question` text beneath it.